`claude_file_uploaded` is the Claude Compliance API activity type that records a file upload. The required `claude_file_id` gives the tagged ID of the uploaded file, e.g. "claude_file_01HX...". The optional `claude_project_id` holds the project ID if the file was uploaded to a project. The `filename` field is deprecated and no longer populated, because the feed carries the object ID; resolve the file's name through the Compliance API.